`usage_report` and `cost_report` are the endpoints of Claude Platform's legacy Usage & Cost Reports. They are curl-only and are not available in the SDKs, so there is no SDK method to call for either one. Claude Platform also has a Usage and Cost Analytics API, which uses a beta header and has a migration table from these legacy reports.